The customer support voice-to-insights pipeline is a scenario in the `scribe` skill of the partner-built Zoom plugin for Claude. It ingests call recordings from storage or exported meeting assets, transcribes them with `scribe`, stores each transcript with speaker and timing metadata, and then runs downstream analytics. Its guardrail keeps `scribe` focused on transcription. Sentiment analysis, keyword detection, escalation logic and quality-assurance (QA) scoring run in the developer's own downstream services once the transcript has been generated.